A designer named Joaquín believes that a shorter signup form will work better for his company's invoicing tool. His manager wants evidence, so he plans to test the idea in PostHog and check on the outcome as it comes in. He looks at the PostHog connector for Claude to see which tools apply.

The connector's Claude marketplace listing says that users can run and monitor experiments. It lists four experiment tools:

```
experiment-create
experiment-get
experiment-get-all
experiment-results-get
```

Judging by their names, `experiment-create` fits setting up the signup test, and `experiment-get-all` fits checking which experiments his team already has. `experiment-get` fits looking up a single experiment, and `experiment-results-get` fits fetching the results that his manager asked for. All four names begin with the singular `experiment-`, including `experiment-get-all`.